**Q: My Claude Sonnet 5 agent uses Claude Opus 4.8 through the advisor tool and forces tool calls. Will it run as is on Claude Sonnet 5.5?**

No, both pieces break. On Claude Sonnet 5.5 the advisor tool rejects Claude Opus 4.8, Claude Opus 4.7 and Claude Sonnet 5 as advisors, and forced `tool_choice` (the `any` and `tool` forms) returns a 400.

Check the other breaking changes from Sonnet 5 at the same time. Thinking blocks are tied to the model and the conversation. Computer use on the Claude API and Google Cloud needs the `computer_toolset_20260801` toolset. The fifth change is that `thinking: {type: "disabled"}` returns a 400; send `{type: "between_tools"}` at effort `high` or below to turn thinking off.